**When every Claude API request carries the same long manual**

Suppose an application pastes a lengthy manual into each Claude API prompt, while a typical call needs only a section or two. Those calls are sending input the task does not use, and the remedy is on-demand retrieval: expose the manual through a tool or a skill. Keep it inline, however, if the bulk of it is consulted on most calls, since prompt caching makes a document in the cached prefix inexpensive. Keep it inline too if eval results show failures on cases decided by rules that the model must now search out.